Geographic control over Claude's inference and stored data is eligible for zero data retention (ZDR), with a caveat: Covered Models are subject to restrictions, so the eligibility is not unconditional for them. The controls involved are the per-request inference geo and the workspace-level workspace geo, which Claude Platform groups under the feature name data residency.